**Three cache breakpoints in the commerce-agents reference agents**

The GitHub repository anthropics/commerce-agents includes a Claude Code plugin, commerce-builder, and one of its skills is commerce-prompt-caching. The skill describes how the repository's reference shopping and merchant agents assemble requests so that the prompt cache stays stable. Its topics are the split between static system text and per-request context, the fixed tool list, the rolling conversation breakpoint, the config fields that count as prompt bytes, and verification. It is meant to load when someone writes or reviews a commerce agent's prompt assembly, when cache reads are zero, or when a turn's latency or cost is in question.

The design begins with the order of a request. The cacheable prefix starts with `tools`, continues with `system`, and ends with the messages. A breakpoint is a mark that closes a span, and the next call reads that span back from cache.

The reference agents set three breakpoints, one for each part of the prefix. All three helpers live in `commerce_common/prompt_assembly.py`:

```python
with_tool_cache_control(tools)                            # the last tool
build_system_blocks(static)                               # the static system text
build_request_messages(messages, rolling_breakpoint=...)  # the newest persisted message
```

The first helper marks the final entry in the tool list. The second marks the static system text, and nothing that varies per request is placed in `system`. The third is called the rolling breakpoint because it follows the newest persisted message as the conversation grows. It marks the last persisted block, and it does so only on the outgoing request. The call that follows can then read the earlier rounds from cache, including their search payloads.